**Q: Same lot number on two different parts. Which mismatch class is that in Claude for Manufacturing?**

That is Class 8, "Duplicate key", in the plugin's data-consolidate skill, which sorts join problems into eight classes. The skill's `mismatch-classes.md` reference gives two cases for it: the same lot number on two different parts, and the same production work order appearing twice with different quantities. Detection rests on one test, which is whether a key appears more than once on a side of the join where it should be unique. Uniqueness is judged at the tab's grain, so on the `production_output` tab it is the combination of production work order, shift and production day that must not repeat.